**I thought you always had to create a Managed Agents session first and send the opening message in a second call. Is that still necessary?**

It isn't. `POST /v1/sessions` in the beta Claude API takes an optional `initial_events` array, which delivers events to the session at creation. The events are processed in order, and you can include a maximum of 50.

Two event types are supported there. A `user.message` event sends a user message to the session. A `user.define_outcome` event defines an outcome that the agent should work toward, and the agent begins work as soon as it receives one. Other event types are not supported in `initial_events`.